**I heard Travelers cut its code-merge time in half. Is that what Anthropic reported?**

Yes. Anthropic's case study on Travelers, "Deepening risk expertise through AI," reports a 50% reduction in time to merge code as one of its results. That figure sits beside the count of nearly 25,000 Travelers employees with Claude assistants. The measure concerns how long it takes to merge code, and it lines up with the case study's broader statement that Travelers teams are merging code into Travelers' environment faster. The case study also says those teams are writing more code and committing it more frequently, though the 50% number is attached specifically to merge time.